A finance analyst at a small software company is estimating what an automated pull request assistant might cost per run. While browsing the GitHub repository anthropics/claude-code-action, she finds a page ending in "**Cost:** $0.0347 | **Duration:** 18.8s" and wonders whether she can put those figures in her spreadsheet.

She should leave them out. The file, `test/fixtures/sample-turns-expected-output.md`, is a test fixture: it shows the expected Markdown "Claude Code Report" for a sample run. Its cost, duration and token counts (such as "150 input, 75 output") are made-up sample data. The other details are placeholders too, including the path `/path/to/sample/file.py`, the repository `example-repo` under owner `example-org`, and pull request #123. The file is useful for seeing the layout of the report, and it does not measure a real job.